Configuration in a Claude Code plugin manifest stays minimal when the plugin relies on default locations such as `./commands/` and `./agents/` wherever it can. A plugin that departs from the standard layout is advised to document its custom paths and explain why. Related components belong together in logical groups, and the author should verify on several systems that paths resolve. These four recommendations for `plugin.json` component paths come from the manifest reference in the plugin-structure skill of the plugin-dev plugin.